"Building a skill that already exists" is a failure mode in the gotchas file of the build-agent skill, within Anthropic's Small Business plugin. A duplicate clutters the plugin's router (the component that picks a skill from a plain-English request), competes for triggers with the shipped skill and will be maintained by nobody. In the file's example, an owner wants to chase unpaid invoices, which is close to what the existing `invoice-chase` skill does, so Claude should offer to check whether that skill covers the case first.